**Q: How does Claude apps gateway find a developer's real IP address when every request comes in through our load balancer?**

It relies on `listen.trusted_proxies` in `gateway.yaml`. List the front end's source ranges there, and add the front end's own IP address if it is a load balancer or an Ingress. The gateway honors `X-Forwarded-For` only when the TCP peer, the address connecting directly to it, is in that list. It then walks the header's chain past trusted hops until it reaches the developer's IP. Audit events and per-IP sign-in rate limits use that address.

For an internal Application Load Balancer in front of Cloud Run on Google Cloud, the entry looks like this:

```yaml
listen:
  trusted_proxies: [169.254.0.0/16, <your-proxy-only-subnet-cidr>, <your-load-balancer-ip>]
```